Late on a Friday, the lone developer of a crossword-hint app wants to try registering one solver with Anthropic before deciding which account data to map. She is looking for the least she can send and still get a working record back.

On Claude Platform that record is a user profile, which lets Anthropic tell one end customer's requests from others'. Every field is optional, so the minimal call to `POST /v1/user_profiles` carries an empty JSON object as its body:

```json
{}
```

The response is a user profile with an ID that begins with `uprof_`. Because the body sets no `access_type`, the result is an `application` user profile, the type for end customers who use your product, which describes a crossword solver. She saves the ID with the solver's account and sends it on every Claude API request made for that person.